**Q: How do I un-redact plugin names in Claude Code's OTel events?**

Set the environment variable `OTEL_LOG_TOOL_DETAILS` to `1` on every machine that exports telemetry:

```text
OTEL_LOG_TOOL_DETAILS=1
```

One place to put it is the `env` block of the managed settings that already configure your OpenTelemetry exporter. With the variable set, the `plugin_loaded`, `plugin_installed`, and `skill_activated` events carry real names for plugins that Claude Code otherwise redacts, meaning those that are neither built in nor from official-tier marketplaces. It doesn't restore everything: on the cost counter you get the real `plugin.name`, but `marketplace.name` remains absent for those plugins.